**What the C# `AnthropicBedrockClient` constructor receives**

`AnthropicBedrockClient`, from `Anthropic.Bedrock` in the Anthropic C# SDK, is constructed from the awaited result of `AnthropicBedrockCredentialsHelper.FromEnv()`, with a `?? throw` guard for missing credentials. Its region comes from `AWS_REGION`, and the `Model` value picks US regional routing on Amazon Bedrock's `bedrock-runtime` endpoint:

```csharp
using Anthropic.Bedrock;
using Anthropic.Models.Messages;

AnthropicBedrockClient client = new(
    await AnthropicBedrockCredentialsHelper.FromEnv()
    ?? throw new InvalidOperationException("AWS credentials not configured.")
);

var response = await client.Messages.Create(new MessageCreateParams
{
    Model = "us.anthropic.claude-opus-4-6-v1",
    MaxTokens = 256,
    Messages = [new() { Role = Role.User, Content = "Hello, world" }],
});
```

Claude Opus 4.6 can return a 400 when sent `2026-10-21`, the latest SDK's default API version.